**Running on whichever Skill version was published last**

An application that generates PDFs with Claude may want each call to use the Skill version published most recently. The Claude Messages API expresses that with a single word in the Skill's entry. Agent Skills, such as the Anthropic-managed PDF Skill, are listed under `skills` in the `container` parameter, and each entry there states a version:

```json
{"type": "anthropic", "skill_id": "pdf", "version": "latest"}
```

The word is `"latest"`, and the field that takes it is `version`.